**Choosing the large window for an in-house model name**

Hana is a research librarian who works through very long archives in Claude Desktop. Her university's LLM gateway offers a model under a house name, and she wants her session to plan for a million tokens.

The entry in the model picker decides this. Behind a gateway, a session assumes its context window, and it assumes 1M tokens for any model ID when the user picks either of these:

- The **1M context window** entry.
- The single entry that comes from the `prefer1m` or `modelPrefer1mContext` setting.

This figure is an assumption, since the session can't read the real window from the provider. If the gateway or provider accepts less than 1M tokens, requests past that limit fail, and the session compacts and retries only when the provider's too-long error reaches it unchanged.